**Where the candidate companies come from**

Before approving a new tool, the head of business development at a mid-sized fund has one question: when Claude hands over a list of acquisition candidates, where has it looked?

For the `deal-sourcing` skill, which ships in the private-equity plugin of Anthropic's anthropics/financial-services repository, the answer is web search. In Step 1, Discover Companies, the skill tells Claude to use web search to find companies that match the user's criteria, such as sector, revenue range and geography. It names four kinds of material to look at:

- industry reports
- conference attendee lists
- trade publications
- competitor landscapes

The firm's own Gmail and Slack serve a different purpose in this workflow. They are searched in Step 2, the CRM Check, to see whether anyone has had prior contact with the companies that the web search turned up.